Storing a customer's token where a sandboxed agent can use it raises two concerns in Linked billing, a Claude Platform OAuth beta feature: who can open the token, and what the agent sees during an update. The update is handled by writing the fresh OAuth access token to a separate new file and then renaming it over the current one, which rules out a partial read. Access is handled by file permissions, with `0700` on the `credentials` directory and `0600` on the token file.